**Platform org vs. Enterprise org: picking an analytics API**

*I consult for two clients. One has developers using Claude Code through the Claude Platform. The other bought Claude Enterprise for the whole company. Both want usage reporting. Same integration for each?*

No, each client needs a different API, because the choice follows the Claude product that the organization manages. Your Claude Platform client should use the Claude Code Analytics API. It belongs to the Admin API and reports daily Claude Code productivity metrics for each user. Your Claude Enterprise client should use the Claude Enterprise Analytics API, which has a wider view: organization-wide engagement, adoption, and cost data across chat, projects, Claude Code, and other Claude products. The keys differ too: a Console Admin API key for the first, an Analytics API key for the second.